**What do the `~~` words in the HR plugin's files mean? I keep seeing things like `~~HRIS`.**

Those are placeholders. In the `human-resources` plugin of Anthropic's knowledge-work-plugins GitHub repository, plugin files write `~~category` to stand for whichever tool the user has connected in that category. The word after the two tildes names a kind of tool, not a product. `~~HRIS`, for instance, could refer to Workday, to BambooHR, or to any other HRIS that has an MCP server. So when a file in the HR plugin mentions `~~HRIS`, read it as "the HRIS you connected."